# The layout of an ELA differentiation plan in `k12-lesson-differentiation`

`k12-lesson-differentiation` is one of the agent skills in the GitHub repository anthropics/k12-teacher-skills. It adapts an existing lesson into below, at and above grade-level tiers. For English language arts (ELA), the teacher receives one plan, `id: teacher_plan`, whose sections follow a fixed order.

The header opens the plan with the standard quoted verbatim, then grade, strand (RL, RI, W, SL or L), duration, curriculum and learner needs. When the teacher has named no specific needs, the learner-needs line reads: "UDL defaults applied — sentence supports and vocabulary support across all tiers." UDL stands for Universal Design for Learning.

Learning Objective comes next. The objective is carried over from the original lesson and does not change from tier to tier.

The Differentiation Overview is a single short paragraph of no more than 3 sentences. It states the approach, confirms that all tiers share the text, and names the prerequisite and forward standards by code and a short gist. Full standard text stays out, since the header already quotes the target standard. The skill uses CCSS (Common Core State Standards) where the state uses CCSS or CCSS-aligned standards, draws on the state's vertical alignment when the state is known, and footnotes the CCSS code when it stands in as a proxy for a non-CCSS state.

Tier Design follows as one `table` block, never three labeled paragraph stacks. Its columns are Below (Group A), At (Group B) and Above (Group C), and its rows are Grounded in, Scaffolds / extension, Conferring move and Worksheet tasks.

The remaining sections, in order, are Formative Check, Anchor Activity, Flexible Grouping, Why this works (1), Why this works (2) and Next Steps. Each "Why this works" section explains one specific tier design choice and the reasoning for it.